**Manual control, end date passed, no event**

*One of our manual controls had an attestation with a `review_date` of last week. Nothing showed up in the Compliance API Activity Feed. Is my poller broken?*

This silence alone doesn't show a fault. Three limits apply to Security posture attestation activities. An attestation of a manual security control never gets a `lapsed` activity, which is the `action` value for an attestation that ended automatically. More generally, not every change that could end an attestation produces a `lapsed` activity. Finally, not every end date that arrives gets an activity, so an integration should not wait for one.

The `review_date` field tells you the UTC day on which the attestation is due to end. For current results, use the Security posture results endpoint.